**Q: Refunded my Claude Max subscription. There's still a balance under Promotional credits in the Console. Usable or dead?**

Usable, until it expires. Claude API credits you've already received from a Claude Max, Ultra, or Team plan survive a refund, a cancellation, or a downgrade to an ineligible plan (Free, Pro, and Enterprise aren't eligible). What changes is the supply: new credits stop when your plan ends.

The normal expiry still applies, meaning the end of the billing cycle (monthly for annual plans) with no rollover. The amount and expiry date are listed in the **Promotional credits** section of the Claude Console Billing page, `platform.claude.com/spending/billing`.